Once, for this project, or always: these are the three options on the approval card a scientist sees when an agent wants to run code, open a folder, or reach a new website. One permissions screen lets the scientist review or revoke any of those decisions. Execution of a task also waits on approval of a step-by-step plan, which remains on view as a checklist that can be narrowed or edited mid-run. Anthropic describes this Claude Science design as "Plans before actions, permissions you can see."